**Worked Example: Bringing an Existing Group Under Terraform**

Suppose an Anthropic organization already has an RBAC (role-based access control) Group called "Engineering", and an administrator wants to manage it as code with the Anthropic Terraform provider, which is in public beta. The resource for this job is `anthropic_beta_rbac_group`.

The administrator begins with the smallest configuration that the resource accepts. It matches the example in the provider's documentation, where "Engineering" is a sample name, and it sets only the name:

```terraform
resource "anthropic_beta_rbac_group" "example_beta_rbac_group" {
  name = "Engineering"
}
```

Since the group already exists, the next move is an import. Imports identify the group by its ID, so the administrator substitutes the real ID for the placeholder in this command:

```shell
terraform import anthropic_beta_rbac_group.example_beta_rbac_group '<rbac_group_id>'
```

Afterward the administrator looks at `role_ids`, the read-only attribute that lists the IDs of the RBAC Roles attached to the group, and finds the value `null`. Concluding that the group has no roles would be a mistake. For this attribute, `null` means that role data was temporarily unavailable, which differs from an empty list. The administrator retries in order to tell the two cases apart: a list of IDs shows the attached roles, an empty list shows that none are attached, and another `null` shows that role data was again unavailable.